`input_json_delta` is the delta type that a Claude Messages API stream uses for `tool_use` content blocks, the blocks in which Claude calls a tool. Each delta updates the block's `input` field and carries its fragment in `partial_json`. Those fragments are partial JSON strings, a design that supports maximum granularity. The final `tool_use.input`, by contrast, is always an object.

```sse
event: content_block_delta
data: {"type": "content_block_delta","index": 1,"delta": {"type": "input_json_delta","partial_json": "{\"location\": \"San Fra"}}
```